**Asked by someone used to request/response APIs:** I figured I'd post the prompt, then subscribe for events. Is that order fine for Managed Agents?

**Answer:** Reverse it. To follow a Claude Managed Agents (beta) session from your message through to the agent's answer, open the event stream first and send the `user.message` afterward. In Python, the send goes inside the stream's `with` block, ahead of the loop:

```python
with client.beta.sessions.events.stream(session_id) as stream:
    client.beta.sessions.events.send(
        session_id,
        events=[
            {
                "type": "user.message",
                "content": [
                    {"type": "text", "text": "Which files in /invoices list a late fee?"},
                ],
            },
        ],
    )
    for event in stream:
        print(event.type)
```

The stream is then already open when the agent begins. If the agent starts a workflow run, your loop reads `workflow_run.created` and can track that run until its `workflow_run.status_ended`.